**Briefing: Claude Enterprise analytics and cost controls, July 2, 2026**

On July 2, 2026, Anthropic announced three kinds of additions to Claude Enterprise: richer admin analytics, model-level entitlements and spend alerts. The company explained the move by pointing to how the product is used. As Claude takes on more difficult and complex agentic work across an organization, Anthropic said, usage and cost patterns look different from those of a standard chat tool.

The additions were layered onto controls that Anthropic already provided. These were spend caps at every level, access and model routing, effort controls, and a usage analytics dashboard with exports and an Analytics API.

*Analytics.* The admin dashboard breaks usage and cost down by group and by user. Output appears directly beside its cost, including artifacts created, files edited, and skills and connectors used. The breakdown can follow the existing org chart, because admins can filter by the SCIM groups that their IT team already manages.

*Model defaults and entitlements.* A default is the Claude model that a new conversation starts with, and admins can set it across chat, Cowork and Claude Code. The purpose is that routine work doesn't necessarily default to the most expensive option. Entitlements govern availability: admins decide which models specific roles, or the entire organization, can use.

*Spend alerts.* Admins are notified when spend reaches 75% of an org-level spend limit and again at 90%. Anthropic describes these spend-threshold alerts as giving admins time to raise the cap before anyone gets blocked mid-task.